The recommended size for a `CLAUDE.md` file in Claude Code is under roughly 200 lines. Once the file has no room left, adding a new note means removing an old one. The limit matters because Claude Code prepends `CLAUDE.md` to every turn, so each line occupies space in the context window (the maximum text the model can consider at once) on every message of the session.